**I was going to write all my tools first and bolt on login at the end. Any reason not to for a Claude connector?**

Reverse the order: settle authentication before you write tool code for the MCP (Model Context Protocol) server behind your connector. Your options are OAuth 2.0, a static credential sent as a request header, or no authentication. If you pick OAuth, be aware that Claude's OAuth client departs from the generic MCP specification in a few places, so reading the spec alone isn't enough. Compare four parts of your setup with Claude's client: the authorization specification version, client registration, the redirect URI, and token refresh.